**Lab exercise: an overnight job whose subagents ask for permission**

*Setting.* A Python service starts a Claude Managed Agents (beta) session every night. A coordinator agent delegates repository cleanup to subagents, each in its own thread, and nobody is watching. Dynamic workflows are on.

*Task 1: decide how many streams to read.* One is enough. Whenever a subagent needs the client, the platform cross-posts the request to the primary thread, and `session_thread_id` records which thread sent it.

*Task 2: list what can arrive.* A subagent needs the client in two situations. The first is a tool call paused for approval, because its permission is `always_ask` or because it is `auto` and no determination was reached. The second is a custom tool call whose result the client must supply.

*Task 3: write the approval step.* `approve()` is the service's own function, not part of the SDK. It may ask a person or apply a rule, and it should deny when unattended.

```python
confirmed = set()

def approve(event):
    return False  # unattended: deny

# in the stream loop, for each tool-use event
if event.evaluated_permission == "ask" and event.id not in confirmed:
    confirmation = {
        "type": "user.tool_confirmation",
        "tool_use_id": event.id,
        "result": "allow" if approve(event) else "deny",
    }
    client.beta.sessions.events.send(session.id, events=[confirmation])
    confirmed.add(event.id)
```

The `confirmed` set holds the IDs already answered in this session, so a call is confirmed once.

*Task 4: place the step correctly.* Threads of a workflow run cross-post their calls too, and those get a reply as each event arrives rather than after a `requires_action` idle. The same holds for async tools: each call is answered at its own event, not from an idle.